**Handover note: upkeep for three MCP tunnels in a Claude Enterprise organization**

You are inheriting three tunnels. On any of them, requests fail when the connect token, the server certificate or the certificate authority (CA) expires. The server certificate identifies our proxy to Anthropic, and the CA signs it.

**Tunnel A, deployed with Helm.** The setup component of the tunnel stack created its certificates. The chart schedules renewal of the 90-day server certificate, so there is no renewal job of ours to maintain.

**Tunnel B, deployed with Docker Compose.** The certificates have the same origin, but scheduling the 90-day renewal is our responsibility. Confirm that the schedule exists.

For both A and B, the CA lasts 5 years. Replacing it requires a new setup token, the credential that lets the setup component manage CAs. Don't go looking for the original setup tokens: a running install doesn't use one, so their absence won't interrupt requests.

**Tunnel C, our own certificates.** No setup token is involved. Its upkeep is different, so don't copy the routine from A or B.

**Getting tokens.** You can't borrow one from a neighboring tunnel, because every token works for one tunnel alone. Ask an Owner or Primary Owner, who creates connect tokens and setup tokens in claude.ai and selects the lifetime. Name the tunnel in your request, along with the lifetime that you want. Each tunnel is capped at 20 connect tokens and 20 setup tokens.